To test her company's new prompt checker, an organization Owner typed several prompts into Claude, but none reached the checking server. She then tried a colleague whose custom role has "Capability access" set to "All capabilities", with the same result.

The cause can be role-based inclusion in Inference hooks, the feature that sends prompts to the organization's endpoint for a verdict. The Compliance API feed (`GET /v1/compliance/activities`) shows it as `rbac_inclusion_enabled` on the `inference_hooks_config_updated` activity. With it on, requests from members whose role lacks the Inference hooks inspection permission are not sent.

Only a custom role to which that permission was added grants it. "All capabilities" and "All generally available" do not grant it. Members on built-in roles such as User, Admin or Owner never have it. A valid test needs a member on a custom role with the permission added.